Deciding whether several search queries belong on one page or need distinct pages is the use case for one skill in Automations.app's Keyword Research Skills plugin for Claude. The marketplace listing describes its method as grouping keyword variants by user intent and by overlapping organic URLs. That skill is named `keyword-clustering`.